**Who starts the sessions, and where do they run?**

Two questions separate two ways of running parallel Claude Code sessions. To have Claude itself start the sessions in the cloud and track them from a single conversation, the feature to choose is Projects. To dispatch every session yourself and have it run locally on your machine, the feature is agent view, a research preview screen that the `claude agents` command opens.